Admins who worry that asking for feedback might cut into someone's work in Claude can count on a running task never being interrupted. The questions wait for a natural pause, which means after a reply in chat or between tasks in Cowork, and then show up on a small card. This is how Claude surveys, in beta for Enterprise plans, are presented to users in the selected audience.